**How can I confirm my tool definitions are being cached?**

*So I added `"cache_control": {"type": "ephemeral"}` to the final tool in my `tools` array, and honestly I can't tell if anything changed. Where do I look?*

Compare `usage` across two Claude Messages API responses. On the first request, `cache_creation_input_tokens` reflects the token count of all your tool definitions, since they are being written to the prompt cache as one prefix. Send another request with the same tools within the cache lifetime, which defaults to 5 minutes, and those tokens are reported under `cache_read_input_tokens` instead. That shift from the creation field to the read field shows the tools being served from cache.